**Reference card: terms and resources for a Claude model migration**

**Migration target.** This is the model that an application moves to when it leaves a previous Claude version. Anthropic documents five of them, its latest models: Claude Haiku 5.5, Claude Sonnet 5.6, Claude Opus 5.6, Claude Mythos 5.2 and Claude Fable 5.2.

**Claude Fable 5.2 and Claude Mythos 5.2 migration guide.** One guide serves two targets under this title. A developer looking for instructions on moving to Claude Mythos 5.2 finds them here, in the same place as the instructions for Claude Fable 5.2.

**Models overview.** This part of the Claude Platform documentation holds the performance comparisons. It is the resource to review when the open question is how Claude models compare with one another.

**API overview.** Detailed specifications of the Claude API are found here. It suits the stage when a developer is checking application code against how the API is specified.

**Claude Platform release notes.** These notes are the record of API updates, and Anthropic recommends reviewing them as part of a migration.

*Matching a question to an entry*

- A developer asks, "Is Claude Sonnet 5.6 one of the models I can migrate to with a documented guide?" It is one of the five targets.
- Another asks, "How does Claude Haiku 5.5 perform next to Claude Opus 5.6?" Performance comparisons belong to the Models overview.
- A third asks, "Where do I read about upgrading to Claude Mythos 5.2?" The joint Fable 5.2 and Mythos 5.2 guide covers it.
- For "What has been updated in the API?" the release notes are the place to look, while "What is the precise specification?" leads to the API overview.